**Queue or stack? How the Anthropic SDK chains its middleware**

*Quick one: with `middleware=[first, second]` in the Python SDK, does `first` also get the response first?*

No, `first` gets the response last. Middleware is code that the Anthropic SDK runs around each HTTP request, and it executes in registration order, with every middleware wrapping the one registered after it. On the way out, the "before" code of `first` (everything ahead of its `call_next(request)` call) runs ahead of anything in `second`. On the way back the direction flips: `second` finishes its "after" code, and only then does the "after" code of `first` run. The earliest-registered middleware is the outermost layer, so it opens the sequence and also closes it.